The workshops at Code with Claude: Extended San Francisco (May 7, 2026) were described by Anthropic as the same hands-on sessions it uses to train its own technical staff, adapted for attendees. The listed activities were shipping a first managed agent, giving it memory, writing evals that move the score, and composing multi-agent systems. All of that was then to be put to the test in a live agent battle.